**Q: My slash command has grown into this long thing that validates, then analyzes, then recommends, and honestly I get lost reading my own file. Any tidy way to break it up?**

The plugin-dev plugin's command-development skill has a pattern for this called commented sections. You divide a complex multi-step Claude Code slash command into labeled parts using HTML comments, and after each label you add a second comment describing what that part does. The skill's example has the same three stages as your command, and its validation part checks for a Git repository using the !` bash execution syntax. Abridged:

```markdown
<!-- SECTION 1: VALIDATION -->
<!-- This section checks prerequisites before proceeding -->

Checking prerequisites...
- Git repository: !`git rev-parse --git-dir 2>/dev/null`

<!-- SECTION 2: ANALYSIS -->
<!-- Analyzes the differences between branches -->

<!-- SECTION 3: RECOMMENDATIONS -->
<!-- Provides actionable recommendations -->
```